**What counts as an update to a Claude Academy enrollment**

A change in a member's progress (`status`) or badge time (`badge_issued_at`) counts as an update to a Claude Academy enrollment. So does the member moving the enrollment to this organization, and so does Claude Academy recording the enrollment. Whichever of these happened most recently supplies the RFC 3339 timestamp in `updated_at`, a field of the `BetaAcademyEnrollment` object. Claude Enterprise organizations read it through the Claude API's beta List Academy Enrollments endpoint, `GET /v1/organizations/academy/enrollments`, which is closed to Claude Platform (Claude Console) organizations and to those with HIPAA readiness enabled.